An engineer at a lumber yard wired up an Amazon S3 bucket for a stock-query assistant with in-house scripts, and the retirement ticket now reads "cut Anthropic off and confirm that the files are gone." Those are separate jobs. For customer-owned storage in Enterprise Frontier Safeguards (EFS, in beta on Claude Platform), Anthropic's access ends when the bucket's IAM roles are removed with the tool that created them. With in-house tooling, that means deleting that bucket's IAM roles. It is the last step, done after the delete of the External Storage (Anthropic's record of the bucket) finishes.

Removing the roles doesn't clear the contents. Sealed Safety Data stays in the bucket until the company deletes it. If the bucket holds Transcripts and Safety Cases, its lifecycle rules go on expiring those files until someone changes the rules, so the rules need editing if those files should stay.